# Design note: receiving transcripts by push instead of polling

**Goal.** Our Claude Enterprise organization currently polls the Compliance API, which retrieves activity and chats after the fact. We want transcripts delivered as conversations happen.

**Approach.** Inference hooks reverse the direction of the call: Anthropic sends each governed request to our AI security server and waits for a verdict. An archiving server stores the transcript when it arrives and always answers:

```json
{"action": "allow"}
```

No request is denied by this design. Archival is one of several uses for the feature, next to prompt telemetry, data loss prevention (the most common deployment), sensitivity label checks on uploaded files, and policy engines that enforce our own rules before inference.

**What the archive will lack.**

- *System prompts and tool definitions.* These are never included in what is sent.
- *Context supplied outside a message.* Saved preferences, project instructions, project documents and selected code might not be inspected, so the archive can't be assumed to hold them.
- *Model calls made by features that Anthropic runs for us.* Claude Approvals (beta), Claude Security scans (beta), Code Review (research preview) and smart reports are examples. Their own model calls are not governed requests and never reach the endpoint. The organization sees the results of those calls but not their transcripts.

**Consequence.** A reader of the archive sees the conversation transcript as it was sent for a verdict, which is less than everything that shaped Claude's answer. The archive's description should list the three gaps above so that nobody reads a missing record as a storage bug.